Catalogs store product options differently, and each layout has to become family, variant or plain records for Claude Commerce Agents. A shopping feed has no parent row, so the backend builds one from a prefixed group key, the title and image of the first row, and the options found across rows. A non-purchasable parent already serves as the family, with its children as variants. A product shell holding just one variant is presented with no options under that variant's id. These three cases form the catalog mapping in the anthropics/commerce-agents backend guide.